After fixing a rounding bug in an invoicing tool, a developer reruns the same Claude review and sees the old bug reported again, word for word. The cause is the result journal in Anthropic's orchestration mode example (Python), a local JSON file that lets interrupted fan-outs resume. Its key is the SHA-256 of the subtask prompt alone:

```python
key = hashlib.sha256(prompt.encode()).hexdigest()
```

Editing the invoicing code does not change the prompt, so the journal keeps returning the recorded result. A hit prints `[journal] cache hit for` and the key's first 12 characters to stderr. Deleting the file at `JOURNAL_PATH` starts fresh.

The journal has a second limit. It deduplicates across runs, not within a single fan-out wave, so it cannot be relied on to merge two identical prompts queued in the same wave.